Because agents constantly ingest and produce structured data, Anthropic's structured outputs close a real gap for developers, in the view of one OpenRouter executive. The same executive called structured outputs a valuable part of the agentic AI stack, and said agent workflows run reliably every time and teams can focus on customers rather than debugging tool calls. These remarks, made in Anthropic's November 2025 launch announcement, came from Chris Clark, OpenRouter's COO.